# Messages, token counts, batches and models in the Anthropic TypeScript SDK

The Anthropic TypeScript SDK groups its calls into namespaces on a client object, written here as `client`. A method name usually maps to one HTTP verb and path, and it has a named return type. In the signatures, `{ ...params }` stands for an object of request parameters.

The `client.messages` namespace has three methods of its own. Calling `client.messages.create({ ...params })` sends POST /v1/messages and gives back a `Message`. Its streaming sibling, `client.messages.stream(body, options?)`, has a different signature: a required `body` and an optional `options` argument. What it returns is a `MessageStream`. The third method, `client.messages.countTokens({ ...params })`, posts to /v1/messages/count_tokens, and its result is a `MessageTokensCount` rather than a `Message`.

Message batches are nested one level deeper, under `client.messages.batches`. A batch is represented by the `MessageBatch` type, which both `create` and `retrieve` return. The `list` method returns a page type, `MessageBatchesPage`.

Models sit in a separate top-level namespace, `client.models`. Its `list` method yields a `ModelInfosPage`, and `retrieve` yields the `ModelInfo` for one model ID.

| Call | Request | Returns |
|---|---|---|
| `client.messages.create({ ...params })` | POST /v1/messages | `Message` |
| `client.messages.countTokens({ ...params })` | POST /v1/messages/count_tokens | `MessageTokensCount` |
| `client.messages.batches.create({ ...params })` | POST /v1/messages/batches | `MessageBatch` |
| `client.messages.batches.retrieve(messageBatchID, { ...params })` | GET /v1/messages/batches/{message_batch_id} | `MessageBatch` |
| `client.messages.batches.list({ ...params })` | GET /v1/messages/batches | `MessageBatchesPage` |
| `client.models.list({ ...params })` | GET /v1/models | `ModelInfosPage` |
| `client.models.retrieve(modelID, { ...params })` | GET /v1/models/{model_id} | `ModelInfo` |

A pattern runs through the table: methods that address a single existing object take its ID as a positional first argument, and the ID fills the placeholder in the path.